**`match` stays narrow when namespaces are added**

`match` is the block in a Workload Identity Federation (WIF) rule that decides which Kubernetes tokens qualify for a Claude API access token. It should be locked to the narrowest scope that fits the use case. Consequently, a `match` written for `system:serviceaccount:inference:inference-worker` is left as it is when a workload in another namespace needs access. That namespace gets a federation rule of its own and a distinct Anthropic service account as the rule's target.